**We're automating encryption setup with external keys. Is only the key creation call sensitive, or the workspace call too?**

Both are. In a Claude Console organization, the Admin API calls a request a *sensitive action* when it can change access, weaken protections, or move data, and external key requests change how your data is protected. Creating or changing the key is covered:

```
POST /v1/organizations/external_keys
POST /v1/organizations/external_keys/{external_key_id}
```

Setting a workspace's external key is also covered. That happens when you include `external_key_id` in either of these:

```
POST /v1/organizations/workspaces
POST /v1/organizations/workspaces/{workspace_id}
```

Plan for an access token with the `org:admin` scope on each of these steps, including a workspace creation request that carries `external_key_id`.